Python `anthropic` 2.0.0, TypeScript `@anthropic-ai/sdk` 1.0.0 and C# `Anthropic` 13.0.0 are the first releases of those SDKs on Claude API version `2026-10-21`, and a client in each of them holds one credential. The API key now goes out as `Authorization: Bearer <key>`, the header that an authentication token already used, so the two share it. In the previous majors (Python v1, TypeScript v0, C# v12), a client configured with a key and a token sent both, each in a header of its own.